**Q: I'm setting up Claude for Manufacturing and figured the quickest route is to paste our NetSuite API key into the chat so it can connect. That's fine, right?**

No. The config profile for the plugin's `onboarding` skill tells Claude never to accept a credential, API key or client secret in conversation. Those belong in connector settings on the plugin side.

If a key gets pasted anyway, the instruction is to say plainly that it should be rotated, without repeating any part of it. The secret is to be called "the token you pasted", never quoted as a string, and that holds even inside the instruction to rotate it. Enter the key in the connector settings, and rotate any key that has already gone into the chat.